**Returning to the earlier model after fast mode**

Suppose a Slack thread began on Sonnet, Claude moved it to Opus when fast mode was enabled, and the user now wants Sonnet again. A plain-language request asking Claude to switch models is what brings it back. Sending `@Claude !fast off` does not do so, because that Claude Tag command resets the speed to standard while the thread stays on Opus. Claude Tag is available on Team and Enterprise plans.